A site reliability engineer keeps a long build running in one window and pastes fresh log lines into Claude every few minutes, asking what went wrong this time. She would prefer Claude to react to new output without her acting as courier.

The Monitor tool does that. Claude Desktop v4.16336.0 (2026-11-03) added it to Code sessions in third-party (3P) deployments, where Bash is available. Monitor watches a command, and each new batch of that command's output starts a turn with nobody typing. With the build as the watched command, Claude gets a turn whenever more lines arrive.

An administrator who doesn't want turns to start unattended can switch the tool off by putting `Monitor` in the `disabledBuiltinTools` setting.